# Briefing: Social Studies standards in `k12-lesson-plan-creation`

**Subject.** This briefing covers how the `k12-lesson-plan-creation` skill in Anthropic's k12-teacher-skills repository handles Social Studies when it uses the Learning Commons Knowledge Graph, the connector that gives Claude access to academic standards.

**Purpose of the lookup.** The skill uses the Knowledge Graph to find the authoritative standard statement for the lesson's topic and grade band. Its stated reason is that this "grounds the lesson in the actual standard rather than a paraphrase."

**The state is required.** Social Studies standards live only under a U.S. state in the Knowledge Graph and never under `Multi-State`. A call to `find_standard_statement` must therefore carry the `jurisdiction` parameter as well as the subject:

```
find_standard_statement(code=<code>, academicSubject="Social Studies", jurisdiction="<state>")
```

When no code has been given, the search starts from a `keywords` list instead. The skill caps standard searches at 3 attempts in total, and results from the wrong grade band or course count as a miss.

**Use of the statement.** The verbatim text goes in the lesson plan header under `**Standard:**`. It also anchors two parts of the lesson, the compelling question and the formative task.

**When nothing is found.** A failed lookup does not stop the work, and the skill's instruction is "Do not halt generation." Claude is told to align the lesson to the most relevant state-specific standard from training knowledge and to add a brief note: "Standard lookup not available for [state/code]."